**Timeline: three measurement dates in September 2026**

**Before September 6.** The public tau2-bench harness, as shipped, sent a whole conversation uncached on each turn. An earlier run of `cost-optimize`, a Claude API skill command distinct from `hillclimb`, produced a prompt caching configuration for it.

**September 6.** Anthropic ran two searches with `hillclimb`, the skill's configuration search command, both with that caching on. The retail domain's 114 tasks ran against the Claude API, with Claude Haiku 4.5 playing the user and Claude Sonnet 5 judging. Cost per task counted the agent's and simulated user's tokens at list prices and left the judge out. The agents were Claude Opus 5 and Claude Sonnet 5, which are earlier models than Claude Opus 5.5 and Claude Sonnet 5.5.

**September 8.** A before-and-after pair isolated caching on Claude Sonnet 5 at default effort: three runs each, with only the cache breakpoints toggled, one on the system prompt and one on the latest message. Cost fell 72%, from $0.223 to $0.062 USD a task. The pass rate went from 79.2% to 76.0%, and no cached run beat an uncached one. The gap of under 4 tasks was inside the spread of identical cached runs, too small to measure at that sample size.

**September 24.** A separate experiment gave Claude Opus 5.5 a sentence saying that time matters plus an elapsed-time clock, on an internal set of 70 research-level physics problems adapted from CritPt. The single agent's typical problem took 7% less time and cost 4% less, and the score fell 3.0 points out of 100 (95% interval 0.4 to 5.6 lower). A team of agents showed no clear score change, and its typical time moved 3% or less. These scores can't be compared with published CritPt results.